**Worked example: captioning the thesis charts**

Suppose an analyst is using the report template from the initiating-coverage skill in Anthropic's anthropics/financial-services repository to write up Acme Health, the sample company named in the template's example bullet. The investment thesis calls for three embedded charts, and each needs a title and a source line, the credit for the data printed under a figure. Assume the stock price chart on Page 1 is Figure 1 and the Page 1 metrics table is Figure 2, so the thesis charts start at Figure 3.

The template's title format is "Figure X - [Company] [Specific Metric] [Type of Chart/Analysis]". The first chart is the TAM Growth Chart, where TAM means total addressable market. It is a stacked area chart showing how market size evolves and what opportunity the company has:

```
Figure 3 - Acme Health TAM Growth Chart
[Chart/Table/Graph content]
Source: Company data, [Firm Name] estimates.
```

Next comes the Competitive Positioning Matrix, a 2×2 chart that places the company against competitors on key dimensions. It could be titled "Figure 4 - Acme Health Competitive Positioning Matrix". The third is the Margin Expansion Pathway, drawn as either a waterfall or a line chart of the path to margin improvement, and it becomes Figure 5. Both take the same standard line, "Source: Company data, [Firm Name] estimates."

A table that draws on multiple data sources uses a longer credit:

```
Figure X - [Descriptive Title]
[Table content]
Source: Company filings, FactSet, [Firm Name] estimates.
```

Later figures keep counting upward. The template's own sample titles include "Figure 1 - [Company] Stock Price Performance", "Figure 6 - DCF Sensitivity Analysis ($/share)" and "Figure 7 - Valuation Football Field".